**Briefing: QuickStart in the Claude marketplace**

QuickStart is an accounting plugin for Claude. It appears in the Claude marketplace at claude.com/marketplace/plugins/quickstart, where its short description reads "AI-powered accounting" and an "Add to Claude" link accompanies the entry.

*What it brings into Claude.* The listing names five areas of a company's finances: accounting, banking, subscriptions, SaaS (software as a service) metrics and reporting. It gives three purposes for gathering them in Claude. Users can understand what is happening in their business, they can get answers from their financial data, and they can take action without jumping between tools. The listing opens with its pitch to company builders: "Spend less time managing your finances and more time building your company."

*Who it is for.* The stated audience is early-stage tech startups. For companies that grow, the listing says that there is a path to NetSuite. Its wording is "Built for early-stage tech startups, with a path to NetSuite as you grow."

*What it contains.* QuickStart lists 24 tools by name. Judged by those names, they deal with records, reports, preferences, attachments, notifications, a to-do list and support requests. Examples include `create_record`, `run_report`, `set_preferences`, `set_record_attachment`, `notifications`, `todo_list` and `submit_contact_support_request`.

The descriptions of benefits and audience above are the claims of the marketplace listing itself.